# Timeline of a Proposal Made with the investment-proposal Skill

This timeline traces a proposal for a prospective client under the `investment-proposal` skill in Anthropic's anthropics/financial-services repository.

**The request.** An advisor uses one of the skill's trigger phrases: "pitch new client", "new client presentation", "investment proposal", "proposal for [client]" or "prospect presentation".

**Fact gathering.** The skill has Claude collect the prospect's name and household details, along with what prompted the meeting and whether the prospect is self-directed or already has an advisor. Next come estimated AUM (assets under management), account types and current holdings if the prospect shared them. Goals are recorded, and so is risk tolerance, as conservative, moderate or aggressive or as a questionnaire score. The constraints to note are ESG (environmental, social and governance) preferences, concentrated stock and illiquidity needs. Two last questions ask what the prospect pays now and who else is being considered.

**Production.** Once the proposal is structured and customized, three items are produced: a firm-branded PowerPoint presentation of 12-15 slides, a PDF leave-behind version and a one-page summary for the follow-up email.

**Before presenting.** The skill's instruction reads, "Compliance must review before presenting to prospects".

**Follow-up.** The skill advises following up within 48 hours, with the proposal and a clear next step.

**Onboarding.** The proposal's "Getting Started" section describes what lies ahead: the account opening process, the asset transfer timeline, the required documents and next steps, and what to expect in the first 90 days. A client moving from another advisor also gets a transition plan, which the skill says matters because clients fear the disruption of switching advisors.